A design manager was told by a coworker that the team's Autodesk Fusion link is already set up, yet during Claude for Manufacturing onboarding Claude does not list it as working. He asks, "did you try connecting it?"

The `onboarding` skill counts a connector as live only when its tools exist in the current session and return. A declaration in `.mcp.json` does not count, and neither does someone saying that it is set up.

To his question, the skill has Claude answer no: "I didn't attempt a connection; connector auth is always owner-initiated." Because Fusion is a supported connector, Claude then gives its setup steps, quoted from the known-systems table. For an unsupported system, the reply would instead be that "connector options come at the end."